Every night, a museum submits hundreds of jobs together to produce long illustrated-catalogue texts, one job per collection. Someone set a very generous output ceiling on each job when the pipeline was built for Claude Opus 4.8. The developer now preparing the move to Claude Opus 5.6 needs to know what ceiling to use.

These jobs are batch requests, and on Claude Opus 5.6 each one should be limited to 128,000 output tokens. The step applies when migrating from Claude Opus 5.5, 5, 4.8, 4.7, 4.6, Claude Sonnet 5.5, or Claude Sonnet 5.

The figure applies to each request in the batch, so the developer reviews the output limit on every job and lowers any that exceeds 128,000. When sizing the catalogue texts, it helps to remember that thinking on Claude Opus 5.6 counts toward `max_tokens`.